Two developers at a flashcard company submit nearly the same bulk job to the Claude API, each asking for a backup model on a few tricky pharmacology cards. One gets an immediate 400 and no job at all. The other's job runs, with those few cards marked as errors.

Both hit the same rule: batches don't take `fallbacks`, the parameter that requests another model after a refusal. Only the way it fails differs:

| `server-side-fallback` beta | Outcome |
| --- | --- |
| Used | Creating the batch fails with a 400 error that names the request |
| Not used | That request comes back as an errored result |

The fix for both is to strip `fallbacks` from every batched request. Refusals then appear as results with `result.type: "succeeded"` whose message has `stop_reason: "refusal"`, and the company's own code collects those cards for any retry.